Rosalind works on a partner platform that keeps a local copy of a list published by Anthropic. She wants a history of every release of that list, with the latest one on top, but her notes are a spreadsheet someone updated by hand and she no longer trusts it.

The Claude API has a beta endpoint for this, List Eligibility Lists: `GET /v1/user_profiles/eligibility_lists`. It returns the versions of one eligibility list, and the `policy` query parameter says which list. Results come newest first, so the first item in `data` is the current version.

One condition matters before she writes any code: only platforms that Anthropic has approved for this can call the endpoint. If her platform has that approval, she sends the request with the `anthropic-beta: platform-efs-attestation-2026-11-05` header and replaces the spreadsheet with the response.